Before approving a new add-on for her logistics team, operations lead Roya Rosen keeps a simple habit: she writes down everything it can be asked to do. The add-on in question is Terminal49, a plugin in the Claude marketplace for tracking ocean shipments and containers.

Its listing shows 13 tools, and Roya copies them into her notes:

```
get_container
get_container_route
get_container_transport_events
get_shipment_details
get_supported_shipping_lines
list_containers
list_shipments
list_tracking_requests
search_container
track_container
list_parties
summarize_containers
search_docs
```

Counting by prefix, five names begin with get, four with list, two with search, and one each with track and summarize. The marketplace listing says that Terminal49 helps users find and monitor shipments and containers, inspect routes and transport events, check supported shipping lines, and create tracking requests.